**`permission_policy` for `glob`, `grep`, `read` and `web_fetch`**

`permission_policy` is the permission policy for tool execution in the `anthropic_beta_agent` data source of the Anthropic Terraform provider (public beta). For the `glob`, `grep`, `read` and `web_fetch` configs under `tools.agent_toolset_20260401.configs`, it holds three read-only attributes named `always_allow`, `always_ask` and `auto`. Each of the three has a nested schema that lists no fields of its own. The `grep` paths show the pattern:

```
tools.agent_toolset_20260401.configs.grep.permission_policy.always_allow
tools.agent_toolset_20260401.configs.grep.permission_policy.always_ask
tools.agent_toolset_20260401.configs.grep.permission_policy.auto
```